**Which file a migration changes in the email-agent demo**

Emails in the email-agent demo (part of the anthropics/claude-agent-sdk-demos repository) are kept in an SQLite database, so any schema migration has to be pointed at that database's file. All three ways of running a migration, namely the SQLite CLI, an inline Bun script and a TypeScript program, name the same target. That target is `database/emails.db`, as the CLI command shows:

```bash
sqlite3 database/emails.db < database/migrations/add-imap-uid.sql
```